A veterinary clinic chain has Claude fill in appointment forms in scheduling software that can only be operated with a mouse and keyboard. The automation runs on Amazon Bedrock with Claude Sonnet 5.5. After the team points it at Claude Opus 5.6, every run stops with a 400 error before the first click.

The cause is the version of the computer use tool. On Amazon Bedrock, Claude Sonnet 5.5 and Claude Opus 5.5 accept `computer_20251124`, and Claude Opus 5.6 rejects it. The replacement is the `computer_toolset_20260801` toolset, and the move has three parts: declare the toolset, stop sending the earlier version's beta header, and update the agent loop.

In that loop, handle every `tool_use` block in a turn, because Claude Opus 5.6 can send several actions at once. Read each action from the block's `name`, not from `input.action`, and echo `toolset_name` on the matching result.